# Questions and answers: HIPAA and Claude's Mobile app restriction

The Mobile app restriction setting, available on Claude Team and Enterprise plans, decides which Claude Mobile apps members can use with their work account. Its starting value depends on when an organization first enabled HIPAA.

**What is the default?**
No restriction, under which Claude for iOS, Claude for Android, and Claude for Intune all work. The exception is an organization that enables HIPAA for the first time starting December 2, 2026. It begins with Block all mobile apps, which blocks all three. The third option, Block unmanaged apps, blocks the iOS and Android apps and leaves Claude for Intune working.

**We enabled HIPAA before December 2, 2026. Are we blocked?**
No. Such organizations start with No restriction, and applying the HIPAA configuration later doesn't change the setting.

**What happens on phones when the organization starts out blocked?**
Newer app versions may hide the organization and later remove its saved copy from the phone, unsent drafts included. Nothing is deleted from the user's account. Older versions are blocked as well, but they may show a generic error and they don't remove saved data. A phone that is offline keeps its copy.

**Is the setting locked in a HIPAA-ready organization?**
It can be changed by Owners, Primary Owners, and users in custom roles with Owner access.

**Does a different option alter our BAA?**
Changing the setting doesn't change which features the organization's BAA covers.